Marcus builds internal tools for a marketing agency. He is designing a form where managers pick a colleague and an access level from a dropdown, and the finance lead has asked him to include a billing option.

His form calls Create Workspace Member in the Claude API (`POST /v1/organizations/workspaces/{workspace_id}/members`), the endpoint that adds a user to a Workspace. The dropdown feeds its `workspace_role` body parameter, whose type is `NoBillingWorkspaceRole`. Four values are accepted:

- `"workspace_admin"`
- `"workspace_developer"`
- `"workspace_restricted_developer"`
- `"workspace_user"`

The billing option has to stay off the form, because this parameter cannot be `workspace_billing`. Marcus lists the four accepted strings in the dropdown, sends the chosen one exactly as written alongside the colleague's `user_id`, and tells the finance lead that this endpoint does not assign the billing role to a new member.